Companies that invest in opening their internal knowledge to AI systems will be in a better position to capture value as models become more capable. The reasoning is that organizational readiness, particularly data accessibility and context aggregation, is what most limits enterprise AI value, rather than model capabilities or costs. This argument is the strategic takeaway that the 2026 State of AI Agents Report draws from Anthropic's 2025 Economic Index.